An IT administrator at a logistics company is registering a new Zoom app for a colleague's project. The app will read a user's chat channels and send messages for that user, and the administrator has to decide which kind of app to create and which permissions to request.

The Team Chat OAuth setup example in the partner-built Zoom plugin (anthropics/knowledge-work-plugins repository) lists three requirements for the Zoom Team Chat API:

- **App type:** General App (OAuth).
- **Redirect URL:** the app's callback URL, where the authorization `code` is received.
- **Scopes**, meaning the permissions the app requests. The typical ones are:

```
chat_message:write
chat_channel:read
```

The example calls these scopes typical, so they are a usual starting set. Both settings matter later: a mismatched redirect URL produces `Invalid redirect`, and scopes missing on the app produce `Invalid access token, does not contain scopes`.